**Maximum session length** is a session limit on the Config page of Claude for Government, and the direction of a change decides whom it reaches. Raising or removing it applies to new sign-ins only. Lowering it, or setting one for the first time, also reaches members who are already signed in, and takes up to one idle timeout period (the **Session idle timeout**) to do so.